**Other fields of the `WorkspaceSpendLimitUpdated` object**

`WorkspaceSpendLimitUpdated` is the Claude Compliance API object for the `workspace_spend_limit_updated` activity, a change to a workspace-level API spend limit's amount, returned by `GET /v1/compliance/activities`. Beyond `limit_usd`, `previous_limit_usd` and `request_source`, it can carry `workspace_id`, `tagged_spend_limit_id`, `limit_action`, `organization_id` and `organization_uuid`. Each of those five is optional and is a string or null. The object can also include `created_at`, an optional string.